**Q: Do I need a terminal and some special syntax to launch a subagent in Claude Code? I mostly live in JetBrains.**

Neither is required. Simply asking Claude in conversation is the most flexible way to invoke a subagent, which is an isolated Claude instance with its own context window. Anthropic's April 2026 guide says this works across all Claude Code interfaces: terminal, VS Code, JetBrains, the web and desktop applications. Among the phrasings that the guide says reliably invoke subagents are these:

```
Use a subagent to explore how authentication works in this codebase
```

```
Spin up subagents to fix these TypeScript errors across the different packages
```